The `output-300k-2026-03-24` beta does not cover every Claude model. On models that support it, the beta raises the `max_tokens` cap to 300,000 for Message Batches, the Claude API's way of processing Messages API requests asynchronously. Claude Opus 5.6 and Claude Sonnet 5.6 are both unsupported. In the Go SDK, setting `Betas: []anthropic.AnthropicBeta{"output-300k-2026-03-24"}` on `BetaMessageBatchNewParams` is therefore a step for batches that target other, supported models.